**Q: Our trial has a formal safety endpoint. I assume summary statistics and shift tables are all that the safety analysis part of the anthropics/healthcare FDA protocol template needs?**

A: That would fall short. Section 9.4.4, Safety Analyses, of the template in the clinical-trial-protocol skill does ask how safety endpoints will be analyzed, and its examples are summary statistics during treatment and/or change scores from baseline such as shift tables. A formal safety endpoint adds a further requirement, though. In that case all of the factors called for in Section 9.4.2, Analysis of the Primary Efficacy Endpoint(s), should be included in 9.4.4 as well.